**Q: I've written plenty of agent loops, so I like to guard odd states. What should my loop do if the stop reason says Claude wants a tool but I can't find any tool call in the content?**

Exit the loop. The Claude Cookbook's Python tool-use loop for extended thinking on Claude Sonnet 5.5 handles this case explicitly. Inside `while response.stop_reason == "tool_use"`, it collects every content block of type `tool_use`, the block type in which Claude names a tool and its input. If that list is empty, it prints a message and breaks, since there is nothing to execute and no result to send back.

```python
while response.stop_reason == "tool_use":
    full_conversation.append({"role": "assistant", "content": response.content})
    tool_use_blocks = [block for block in response.content if block.type == "tool_use"]
    if tool_use_blocks:
        ...  # run the tools, append the results, send the follow-up request
    else:
        print("No tool_use block found in response.")
        break
```